The new finance director at a software company must decide how large a reconciling difference can be before someone above the preparer looks at it. According to the reconciliation skill in Anthropic's finance plugin, these escalation triggers should come from the organization's own materiality level and risk appetite, so there is no universal figure. As an illustration only, it gives amount thresholds: an individual item over $10,000 goes to supervisor review, an individual item over $50,000 goes to controller review, and total reconciling items over $100,000 also go to controller review. The director can use those numbers as a starting shape and replace them with values that fit the company. The skill does not provide financial advice, and reconciliations need review by qualified financial professionals before sign-off.